Three capabilities are listed before the breakout room example in the Zoom plugin for Claude reads a room's UUID or listens for moves between rooms: `getMeetingUUID`, `getMeetingContext` and `onBreakoutRoomChange`. They go in a `capabilities` array beside `version: '0.16'`. That object is the argument to `zoomSdk.config()`, called on the `zoomSdk` default import from `@zoom/appssdk`.

```javascript
import zoomSdk from '@zoom/appssdk';

await zoomSdk.config({
  capabilities: [
    'getMeetingUUID', 'getMeetingContext',
    'onBreakoutRoomChange'
  ],
  version: '0.16'
});
```